**An error at creation or empty results later: reading the symptom**

The way a Claude Managed Agents job fails can point to the network setting at fault. A 400 from session creation that names blocked hosts means the declared MCP servers were not allowed; set `allow_mcp_servers: true` or put every server's domain in `allowed_hosts`. Searches and fetches that yield nothing, despite `web_search` or `web_fetch` being enabled, fit an `allowed_hosts` list with no hosts in it. Both symptoms trace back to an environment that uses `limited` networking.